**Q: We updated Claude Desktop to get a fix in the remote server, but one SSH host doesn't seem to have it yet. Why would it lag?**

Claude Desktop swaps in a new remote server on an SSH host when it connects after an update that includes one, and that replacement ends idle Claude Code engines on the host. From Claude Desktop 19.28495.1, the app postpones the replacement for up to 30 days if a session on that host has a `/loop`, a background task, or a scheduled job. The consequence is the delay you noticed: a fix in the remote server arrives on such a host later. Check whether any session there has one of those running or scheduled.